A user at the terminal can answer Claude's question by typing an option number or free text such as "jquery". When the question has `multiSelect` set, the prompt reads "(Enter numbers separated by commas, or type your own answer)". Valid numbers turn into option labels joined by `", "`, and a reply with none is used as typed. The Claude Agent SDK's TypeScript `AskUserQuestion` example does this in its `parseResponse` function, whose body is:

```typescript
const indices = response.split(",").map((s) => parseInt(s.trim()) - 1);
const labels = indices
  .filter((i) => !isNaN(i) && i >= 0 && i < options.length)
  .map((i) => options[i].label);
return labels.length > 0 ? labels.join(", ") : response;
```